**`kubectl get pods` as the readiness half of Helm verification**

`kubectl get pods`, limited to the gateway label, supplies the readiness check for a Claude Enterprise MCP tunnel installed with Helm:

```bash
kubectl -n mcp-tunnel get pods -l app.kubernetes.io/component=gateway
```

Every pod that it lists must show `2/2` under `READY`. This check accompanies the search of the tunnel client's log for `relay authenticated` and `at capacity` after a forward proxy setup, and both must give the expected result. An install that has another install name puts that name in place of `mcp-tunnel`.